**Moving into a worktree in the middle of a Claude Code session**

A Claude Code session doesn't have to be launched in a git worktree to use one. Telling Claude to "work in a worktree" is enough for it to create a separate working directory with its own files and branch. Once there, Claude can go straight to a different worktree under `.claude/worktrees/` by supplying that path, and nothing in the previous worktree is changed or removed. Both the creation and the switch are done by one tool, `EnterWorktree`.